**Getting a 400 after putting a separate `system` prompt inside a `fallbacks` entry. What's wrong?**

`system` isn't an allowed key there. For server-side fallback (Claude API beta, header `server-side-fallback-2026-07-01`), an entry recognizes five keys only: `model`, `max_tokens`, `thinking`, `output_config`, and `speed`. Anything else produces a 400 error. Leave `system` at the top level of the request, where it carries over unchanged to each attempt.

```json
{
  "fallbacks": [
    {"model": "<permitted fallback model ID>", "max_tokens": 2048}
  ]
}
```

List length is the other thing to check. It must hold 1 to 3 entries, so an empty list or a fourth entry also returns a 400. Every entry is tried once, and then the next one runs.